**We buy Claude through Microsoft Foundry, and a sister team uses Google Cloud. Can both teams limit which domains an agent searches and fetches?**

Both can. Restricting web search and web fetch domains in Claude Managed Agents is listed as stable on these platforms:

- Claude API
- Claude Platform on AWS
- Claude Models on Google Cloud (Anthropic managed)
- Claude Models on Google Cloud (Google managed)
- Microsoft Foundry

The feature still comes with a beta header, `managed-agents-2026-04-01`, even though its platform status is stable. The restriction itself is an `allowed_domains` or `blocked_domains` list on the `web_search` or `web_fetch` entry of the agent toolset.